A freelance web developer named Tomasz has a backlog of client chores: an unfamiliar repository to read, missing tests and a broken contact form. He wants to hand some of it off without leaving his command line, and he does not want to lose his say over what changes.

Claude Code is described as serving that purpose. According to Anthropic's page for the webinar "Claude Code in an Hour: A Developer's Intro", Claude Code lets developers delegate real coding work directly from the terminal. The page lists four kinds of work: exploring codebases, writing and running tests, fixing bugs, and committing code.

Those categories cover Tomasz's reading, testing and repair chores. On his worry about oversight, the same page says the delegation happens "all while keeping you in control at every step."